Every Friday, Mei, who coordinates volunteers for a food bank, opens her meeting recaps in one window, copies them, and pastes them into Claude in another so it can draft the weekly update. The shuffling between tabs annoys her, and she asks a colleague whether there is a way around it.

Her colleague points to the Fathom plugin in the Claude marketplace. Its listing makes the claim directly: "No copy-pasting summaries. No context switching. Just better outputs, faster." The reasoning behind the pitch is that the plugin gives access to meeting summaries, transcripts and action items from within a Claude conversation, so there is nothing to carry over by hand. The promise of better and faster results is the Fathom listing's own claim. Mei can try it through the listing's "Add to Claude" link.